**I need a realistic test fixture: what does the JSON look like when a Claude Enterprise custom role is allowed to use just one tool from a connector?**

Here is such a row, as it appears in the `data` array of `GET /v1/organizations/rbac_roles/{rbac_role_id}/permissions`:

```json
{
  "type": "rbac_role_permission",
  "resource": {
    "type": "connector_tool",
    "connector_id": "mcpsrv_01WxYzAbCdEfGhIjKlMnOp",
    "tool_name": "search_tickets"
  },
  "action": "use"
}
```

Notice the two `type` fields. The outer one, `rbac_role_permission`, identifies the row, while the one inside `resource`, `connector_tool`, says the permission applies to a single tool. `connector_id` names the connector, `tool_name` picks the tool on it, and `action` is `use`. Read together, the row lets the role use `search_tickets` on that connector. Pulling real rows from the Admin API takes the `read:members` scope.